**Setting up tasks and memory for the first time**

Getting started with Anthropic's productivity plugin means initializing the task list and memory and bringing up the dashboard. In the example workflow from the plugin's README, Claude creates `TASKS.md`, `CLAUDE.md`, the `memory/` directory and `dashboard.html`. It next opens the dashboard in the user's browser, then asks about the user's role, team and current priorities so that memory has initial content. One slash command triggers all of this:

```
/start
```